When a long chat nears the limit of Claude's context window (its working memory for one conversation) and the user has code execution enabled, Claude summarizes earlier messages in order to keep going. This process is automatic context management. The visible sign of it, which appears only occasionally, is Claude showing that it is "organizing its thoughts." Seeing that phrase means the feature is doing its job.